Two limits bind Anthropic's use of work contributed to the k12-teacher-skills project: the use must not be contrary to the public benefit, and it must not conflict with Anthropic's bylaws as they stood when the Contribution was made. Anthropic accepts these limits in exchange for the Contributor agreeing to terms that reach present and future submissions alike. This exchange is written into the project's Individual Contributor License Agreement, version 2.2.